Suppose an `incidents` Slack channel should stay set up in Claude Tag, but its settings should no longer be managed by Anthropic's Terraform provider. Destroying the channel resource is the wrong move, since that removes the channel from Claude Tag permanently. The fitting tool is Terraform's `removed` block. Swap it in for the resource block, replace any Claude Tag Bundle attachment resources the same way to keep them, then run `terraform apply`.

```hcl
removed {
  from = anthropic_beta_claude_tag_slack_channel.incidents

  lifecycle {
    destroy = false
  }
}
```

Only Claude Enterprise organizations have the beta Claude Tag API that the provider calls.